# Chart Defaults in the Graphing Skill

The claude-tag-data-viz plugin, published in the GitHub repository anthropics/claude-tag-plugins, includes a skill named graphing. The skill has Claude write the plotting code itself, using a small kit called chartkit for typography, color and packaging. Its design rules appear under the heading "Judgement, not flags", which introduces them this way: "These are the defaults of good charts. Deviate when the data argues for it." The rules are starting positions that Claude applies to the data at hand.

Two of the defaults concern how category names are displayed. Labels on the x axis are rotated only when they would otherwise collide, so short labels stay horizontal. Long category names read better on a horizontal bar chart, and the skill points to that chart type for them.

Two more govern the bars themselves. When a chart has few categories, the bar width is capped; the skill's own illustration is that two bars should not fill the canvas edge to edge. Categorical bars are ranked by value, with one exception: categories that have a natural order keep that order.

The legend follows a similar economy. A chart gets one only when it contains more than one series. With a single series, the title does the naming, and no legend is added.

Taken together, these defaults shape even a simple request. A chart comparing one measure across several teams with long names would become a horizontal bar chart, sorted by value, with no legend and a title that names the measure. A chart of the same measure across weekdays with three-letter labels would leave those labels unrotated and keep the days in their natural sequence.